# Worked example: extending a Claude Code plugin from a marketplace entry

A marketplace owner lists a Claude Code plugin named `deploy-tools`. The plugin ships a `.claude-plugin/plugin.json` manifest and keeps these components in their default directories:

```text
agents/reviewer.md
output-styles/terse.md
themes/dracula.json
workflows/release-audit.js
```

Those directories hold, in order, agent Markdown files, output style Markdown files, theme JSON files, and workflow `.js` files. If `reviewer.md` were moved into a subfolder of `agents/`, the subfolder would become part of the agent's name.

**Adding components.** The owner wants to supply an extra theme and an extra agent. That is possible because an entry accepts every manifest field except the directory listing fields, besides fields of its own. One of its own is `strict`, which determines whether the entry may add components to a plugin with a `plugin.json`. The owner omits it, so the default of `true` applies. Claude Code loads the manifest and appends the entry's `themes` and `agents`; `commands`, `skills`, and `outputStyles` would be appended likewise.

**Adding hooks.** The entry also declares `PostToolUse` hooks, and the manifest declares `PostToolUse` plus a second event. The entry's `PostToolUse` matchers replace the manifest's, while the second event keeps the manifest's matchers.

**Listing skills.** One case narrows what loads. If the entry's `source` is the marketplace root and the entry names specific `skills` subdirectories, Claude Code loads just those and skips scanning the default `skills/` directory. The manifest key works differently: `"skills": ["./extra-skills/"]` in `plugin.json` adds to the default.